Where is the answer text? A birdwatching journal app has just received its first reply from Claude's beta Messages endpoint, and the C# developer finds a list of blocks where a string was expected.

In the C# SDK, that reply is a `BetaMessage`, and its `Content` is an `IReadOnlyList<BetaContentBlock>`. `BetaContentBlock` is a discriminated union with 18 variants, which means that each element is one of 18 kinds of block, such as text, thinking or a tool call. Code loops over the list and tests each element with a `TryPick*` method inside an `if`. On success, the `out` variable holds the narrowed type.

```csharp
foreach (BetaContentBlock block in resp.Content)
{
    if (block.TryPickToolUse(out BetaToolUseBlock? tu))
    {
        // a tool call
    }
    else if (block.TryPickCompaction(out BetaCompactionBlock? compaction))
    {
        // a compaction block: don't show or log its Content
    }
}
```

Text blocks are narrowed the same way, through the `Text` variant.